**As I recall the rollout, Claude's AI-powered artifacts reached the mobile apps first and Team and Enterprise plans afterward. Do I have the order right?**

You do. Anthropic announced AI-powered artifacts, which are apps made through conversation with Claude that have AI capabilities embedded in them, on June 25, 2025. It then added two dated updates to that announcement. The update of July 21, 2025 noted availability on the iOS and Android apps. The update of July 31, 2025, ten days later, noted availability on Team and Enterprise plans. The original announcement had listed the artifacts space for Free, Pro, Max and Ultra users.